A Claude Enterprise MCP tunnel on Helm may hold more Secrets than the sample delete command names. If `kubectl -n mcp-tunnel get secrets` also turns up `tunnel-setup` and `tunnel-ca`, add them:

```bash
kubectl -n mcp-tunnel delete secret mcp-tunnel tunnel-connect tunnel-setup tunnel-ca
```

The cleanup is confirmed when the install has no pods or Secrets left, apart from any renewal pods that stay on Argo CD. The command for that check is `kubectl -n mcp-tunnel get pods,secrets`.